**My understanding is that reviewers have to create a dot. account before they can leave comments on a Claude artifact. Is that right?**

No. The Claude marketplace listing for dot., a plugin that gathers feedback through shareable review links, says reviewers don't need to sign up. Its exact wording is "No deploy, no signup for reviewers, no switching tabs." That sentence names three steps that dot. claims to remove. You don't have to deploy what you built before collecting comments, the people reviewing it don't have to register, and you don't have to move to another tab. The no-signup claim is stated specifically for reviewers, the people who open the link and click on the page to leave pinned comments.